# Design note: shell code in a Claude Code plugin and where it works

A Claude Code plugin can carry shell code as executables in a root-level `bin/` directory or as monitors, and each has limits worth settling before release.

**Executables are called on demand.** As long as the plugin is enabled, the Bash tool's shell has `bin/` on its `PATH`, so Claude runs the files as bare commands. With the PowerShell tool the outcome depends on sandboxing: an unsandboxed command sees the files on its `PATH`, while a sandboxed one doesn't. A design that relies on sandboxed PowerShell can't count on bare command names from `bin/`.

**System commands take precedence.** Claude Code places plugin `bin/` directories behind the user's existing `PATH` entries. Overriding `git`, `ls` or any other system command from a plugin is not possible, so each helper needs a name of its own.

**A `bin/` directory narrows distribution.** Neither claude.ai nor Cowork installs a plugin containing a top-level `bin/` directory. Routing the plugin through claude.ai organization settings doesn't lift the restriction. If those users are part of the audience, the plugin must ship without that directory.

**Monitors run for the whole session.** A monitor is a background shell command whose output Claude gets as notifications, letting it respond to log or status changes unprompted. It starts in the session's current working directory and runs unsandboxed with everything the user's permissions allow.

**Monitor lifetime follows the session.** Non-interactive runs with `-p` never start plugin monitors. In an interactive session, turning the plugin off doesn't end monitors already in progress; closing the session does.